Seeing what background information does to Claude's reply takes one question and two browser tabs open to claude.ai. The first tab gets the question alone, and the second gets it along with more context, such as the person's role and research area. Once both answers are complete, they are compared side by side. This exercise comes from the Claude Academy course AI Fluency for Scientists (beta).